What a config asks for and what answered the request are separate facts. Should a model be substituted silently on the server side, no comparison between eval runs of a Claude-powered app holds up. One quick trial, a single smoke case, settles the matter ahead of the first `/claude-api hillclimb` round. Run it, ignore the configured name, and read the `model` field from the response itself.